Two stages into testing faster setups for an auction house's lot-description writer on the Claude API, the developer learns that the cataloguers want a different percentile from the one written down on day one. Her instinct is to overwrite the line in the report and carry on.

In a measured latency search (many latency changes weighed against each other on an eval), the decision rules are written into the report file before the first comparison, so that none is picked after seeing its result. They are not frozen, though. A rule may be changed later, provided the reason for the change is recorded beside that rule in the report file. The developer therefore updates rule 1, which names the wait and the percentile, and adds next to it that the cataloguers asked for the change and why.